**Q: Does the SlickTrip plugin for Claude only search flights?**

No, it covers more than flights. SlickTrip, a travel plugin in the Claude marketplace, supports four kinds of lookup. It searches both flights and hotels with live prices. It shows the cheapest days for a route on a calendar, which helps when you have not settled on a date. It looks up which seats are still open on a specific flight. It can also read a trip that someone else shared with you. After a search, you can set an alert so that SlickTrip keeps checking the price or seat.